**By when do I need to be off an old model?**

*Where's the cutoff date? And is there an automatic fallback if I miss it?*

The cutoff is the model's retirement date on the Model deprecations page, and the move is your job: Claude Managed Agents (beta) doesn't switch agents to a newer model.

Missing the date breaks things in several places. Creating a session returns a 400 error if the agent version uses the retired model as its model or advisor model, or if the agent lists another agent that uses it. Existing sessions on that model fail each new turn with a `session.error` event. A scheduled deployment fails its next run and stops starting sessions. Before the date, update the agents, repoint pins, lists and deployments at the new versions, and move ongoing work to new sessions.